**Refusing a request with a chosen status in Sandbox Runtime's proxy**

To turn a request away before any upstream connection is made, the decider process working with Anthropic Sandbox Runtime's proxy picks a status code from 400 to 599 and may add a short explanation. For example, it can answer request 7 with `"status":451` and `"reason":"not here"`; the `reason` field is optional. The client receives that status, and the proxy dials nothing. In the `srt-proxy` decider protocol this is a verdict whose `action` is `deny`.